**`version` in a Claude Code marketplace plugin entry**

The `version` field in a plugin entry of a Claude Code `marketplace.json` is a version string for that plugin. The plugin's own manifest, `plugin.json`, can set `version` as well. When both do, `plugin.json` takes precedence over the entry, and `claude plugin validate` issues a warning. For instance, with the entry fragment below and `"version": "1.3.0"` in `plugin.json`, the value `1.3.0` wins.

```json
"name": "my-plugin",
"version": "1.2.0"
```